**Recognizing a Workspace that allows all inference geos**

A Workspace that permits every inference geo has the API value "unrestricted". The Anthropic Terraform provider types the corresponding attribute as a List of String, and there the value takes the form of a list with a single element:

```
["unrestricted"]
```

The attribute that carries the permitted inference geo values is `allowed_inference_geos`, found under `data_residency` in the `anthropic_workspace` data source.